Long-running report requests at a brewery-management app are often still in progress when the team redeploys, and the logs say too little to follow what happens. The developer wants more detail in the logs and more time for unfinished requests.

Two optional fields of the MCP tunnel proxy (MCP tunnels on Claude Platform, research preview) address this. `log_level` accepts `debug`, `info`, `warn` or `error` and defaults to `info`. `shutdown_timeout` sets how long the proxy waits for in-flight requests during graceful shutdown and defaults to `30s`.

They sit beside the required fields: `listen_addr` (address and port), `tls.cert_file` and `tls.key_file` (paths to the server TLS certificate and private key), and `routes`.

```yaml
listen_addr: "0.0.0.0:8443"
log_level: debug
shutdown_timeout: 90s
tls:
  cert_file: /certs/server.crt
  key_file: /certs/server.key
routes:
  reports.tunnel.example.com: http://10.0.2.15:8080
```

The addresses, paths and hostname are examples. With no `tunnel_domain` set, the route key has to be an exact full hostname.